A ski resort's operations developer configures Claude in Slack through the Claude Tag API, and seasonal supervisors keep editing the same things by hand. Her workaround is a pinned message asking them to stop.

Claude Tag read-only mode enforces part of that request. While it is on, the changes that people make in claude.ai and Slack are sorted into refused and allowed ones. The rules span four areas: settings, channels, Slack workspaces and Enterprise Grids, and Bundles (which hold things such as instructions, repositories, plugins, credentials, and domains). A refused change is refused for everyone, including the general manager who is an organization owner. Allowed changes still go through, so she should check each area before telling supervisors what is locked. The Claude Tag API is in beta and available only to Claude Enterprise organizations.